Marcus, a sales operations analyst, spent a long chat explaining to Claude which regions matter and how his manager likes tables laid out. He then set up a Friday report whose instructions said only "do the usual summary." The first report ignored his regions and his layout.

The Friday report is a scheduled task in Claude, available on paid plans, and every run of a scheduled task starts fresh. A run works from the task's instructions, so those instructions need to hold everything the job requires. Marcus can fix this by selecting **Scheduled** in the left sidebar or under **Explore**, opening the task and rewriting its instructions in full. A better version reads: "Summarize this week's deals for the North and West regions from the pipeline spreadsheet in Google Drive, in one table sorted by deal size."